**`.until_done()` on the Python tool runner**

`.until_done()` is chained onto `client.beta.messages.tool_runner(...)` in the Anthropic Python SDK. It runs Claude's tool-use loop to completion and returns the final message. That message has a `content` list of blocks, and the readable answer is in the blocks whose `type` is `"text"`. The tools passed in are functions decorated with `@beta_tool`, and the method belongs to the beta namespace.

```python
final_message = client.beta.messages.tool_runner(
    model="claude-opus-5-6",
    max_tokens=1024,
    tools=[create_calendar_event, list_calendar_events],
    messages=[{"role": "user", "content": "List my events on March 30, 2026."}],
).until_done()

for block in final_message.content:
    if block.type == "text":
        print(block.text)
```